**Q: Any way to see which skills and commands are inside a Claude Enterprise plugin build without unzipping it?**

Read the `components` array on the plugin version object that the Plugins API returns. A version is the snapshot of files from one upload, and `components` lists the items in that snapshot. Every entry has a `type`, a `name` and a `description`. Types you may see include `skill`, `mcp_server` and `command`.

Handle a missing description in your parser, because `description` can be `null`, as it is for the `crm` entry here:

```json
"components": [
  {
    "type": "skill",
    "name": "account-research",
    "description": "Researches a customer account before a call."
  },
  { "type": "mcp_server", "name": "crm", "description": null },
  {
    "type": "command",
    "name": "call-prep",
    "description": "Builds a one-page brief for an upcoming call."
  }
]
```